**My preview never grows past the first fragment or two**

*Python, Claude Managed Agents. I call `accumulate_managed_agents_event` on every `event_delta` and ignore what it returns. How do I get everything written so far?*

Use the return value. For each `event_delta` in the Managed Agents beta, look up the earlier snapshot by `event.event_id`, fold in the new fragment, and write the result back to your map:

```python
case "event_delta":
    preview = accumulate_managed_agents_event(
        previews.get(event.event_id), event
    )
    if preview is not None:
        previews[event.event_id] = preview
        text = "".join(block.text for block in preview.content)
        print(text)
```

`previews` is a dictionary of `agent.message` snapshots keyed by event ID, and `text` is the running text. If a preview still stops early, the server might have shed deltas under load. You then hold a contiguous prefix, and the buffered `agent.message` still arrives complete.